**One scope behind the Bundle plugin update**

`write:claude_tag` is all that an Enterprise Admin API key needs to add a plugin to a Claude Tag Bundle, which loads plugins into Claude's Slack sessions. In the Python SDK, the call sends the Bundle's whole new list, replacing the old one:

```python
client = anthropic.Anthropic()

result = client.beta.organization.claude_tag.bundles.plugins.update(
    "capp_011CZkZjLP1cWxj5EtMmdgbq",
    plugin_ids=["plugin_01Hq3vX8kZcN2mB7pR4tY9wL", "plugin_01Mr2wP7sU3aJ8vX5cY6nS9t"],
)
```

Adding a plugin this way adds code to Claude's sessions, so keep the number of people holding such a key limited. The Claude Tag API is in beta and available to Claude Enterprise organizations only.